**Worked Example: Matching Payment Questions to Cashfree Connector Tools**

The Claude marketplace listing for Cashfree, a connector that links Claude with Cashfree, names four tasks that Claude can handle through it: tracking live payment flows, debugging transactions, managing settlements and analyzing business performance. This example takes two of those tasks and pairs them with listed tools. The pairings rest on the tool names.

Suppose a merchant is debugging a transaction and asks Claude about one order. The tools whose names refer to the order itself are `get_order` and `get_order_extended`. For the payments attached to it there is `get_payments_for_an_order`, and for a single payment there is `get_payment_by_id`. If the merchant then turns to a refund, the relevant names are `create_refund` and `get_refund`. The same group of order, payment and refund tools also contains `create_order` and `get_payment_modes`.

Later the merchant moves on to managing settlements. A question about timing points to `get_next_settlement_date`, while a question about rates for instant settlement points to `get_instant_settlement_rates`. Four further tools carry "on_demand" in their names, and each matches a different question:

- Activation status: `get_on_demand_settlement_activation_status`
- Eligible funds: `get_on_demand_eligible_funds`
- Daily limit: `get_on_demand_daily_limit`
- Charges: `get_on_demand_charges`

In total, the connector's listing shows eight tools for orders, payments and refunds and six for settlements.